Several squads at a moving company contribute tools to one shared dispatch assistant built on the Claude API. The engineer who owns it doesn't want each new contribution to widen the set of links Claude can open. The web fetch tool's `url_sources` parameter offers two filters for tool results, and they behave differently once the `tools` array grows. With `"except"`, a tool added later counts as an origin for fetchable URLs. With `"only"`, it doesn't, so `"only"` is the stricter fit here:

```json
{
  "type": "web_fetch_20250910",
  "name": "web_fetch",
  "url_sources": {
    "client_tool_results": {
      "type": "only",
      "tools": [{ "type": "tool_reference", "name": "get_job_sheet" }]
    }
  }
}
```

The client tool `get_job_sheet` must be defined in the same request's `tools` array, or the request fails. A new tool's results qualify only after its name is added to this list.